**Agent proxy credential provisioning link**

An agent proxy credential provisioning link is a one-time link generated by an organization owner. With it, a teammate can submit a credential into a target Claude Code agent proxy profile without holding the owner role. Creating the link produces a `ccr_agent_proxy_provisioning_link_generated` activity in the Compliance API feed at `GET /v1/compliance/activities`. That activity carries `link_id`, the link's identifier, and `profile_id`, the profile in which the submitted credential will be created, for example `"capp_01HX..."`.